Protocol Errors in the Model Context Protocol (MCP) are standard JSON-RPC errors, and according to SEP-1303 (created 2025-08-05) the MCP client catches them at the application level. They are not passed on to the model. Tool Execution Errors, which are reported in tool results, are the only kind forwarded back to it. A server that returns a failure as a Protocol Error therefore leaves the model unable to see the message. SEP-1303 is a historical record, and the current MCP specification governs.